**Finding out why a Claude API file download failed**

An HTTP status alone does not always identify the cause of a failed download, since five different codes share status 400 on `GET /v1/files/{file_id}/content`. The precise code sits in the response body, at `error.details.error_code`, which is where the Claude API's Download File method reports its own errors. Error handling should also allow for the general HTTP errors that any method of the API may return.